Claude Models on Google Cloud (Google managed) serves Claude Opus 5.6 under the ID `claude-opus-5-6`, but requests return a 403 error until data sharing is turned on. The exemption is for projects approved to use the model with zero data retention (ZDR). The step relates to the model's 30-day data retention requirement, which extends to cloud platforms. On the Claude API, an unmet retention requirement shows up as a 400 error.